**AWS's Anthropic model cards as a region reference**

The Anthropic model cards that AWS publishes give, for each Claude model on Amazon Bedrock, its inference profile IDs (prefixed IDs such as `global.anthropic.claude-opus-5-6`) together with the regions in which each ID works. Some cards also name regions that accept the base model ID with no prefix, an exception to the usual HTTP 400 for bare IDs. Expect occasional mismatches with Anthropic's own table of prefixes, because AWS introduces new prefixes after a model is already available.